A control in the Claude Enterprise security center, the page comparing Claude settings with Anthropic's recommended configuration, has one of four statuses. Passed means the value matches the recommendation. Failed means it doesn't match, and the page explains why that matters and where to change it. Not attested means a person needs to confirm the control. Shown for information means the control is reported but not judged.